**`evaluated_permission` values `allow` and `deny` on custom tool calls**

`evaluated_permission` is a field on tool-use events in Claude Managed Agents that tells the client how to treat a call. In a session with async tools, where the agent keeps working while calls run, an `agent.custom_tool_use` event carrying `allow` means the client starts that custom tool as soon as the event arrives, without waiting for an idle. A call carrying `deny` is one the client does not run.